**Credentials accepted by List Plugins**

List Plugins (`GET /v1/organizations/plugins`), a Claude API endpoint for Claude Enterprise organizations only, accepts two kinds of credential. The first is an Admin API key carrying either the `read:plugins` scope or the `read:org_audit` scope. The second is a Compliance Access Key carrying the `read:compliance_org_data` scope. That last scope has a condition: it is accepted only while the Compliance API is enabled. The endpoint is unavailable to Claude Platform (Claude Console) organizations and to organizations with HIPAA readiness enabled.